**We've got a pile of BigID risk cases under one policy and want them in Jira. If I use the Claude plugin, do I end up with a ticket for every case?**

No, the unit is the data source. The `bigid-create-jira-tickets-for-policy-violations` skill in the BigID plugin for Claude turns BigID Security Posture risk cases for a given policy into Jira tickets, and it creates one ticket per data source. According to its description, the skill is meant for whenever a user wants to "ticket," "file," or "track" BigID findings, so a request to file the findings for a particular policy is the kind of request it covers.